**The cloud environment of a Claude Code project**

The cloud environment is what every new cloud thread in a Claude Code project starts in. It sets four things: which domains threads can reach, which environment variables they have, which network secrets are added to their requests, and what the setup script installs before Claude starts. Cloud threads use a default environment until you pick one in **Project settings > Environment**. Projects are in public beta on Pro, Max, Ultra, Team, and Enterprise plans.